# Reading a Claude Async Tool History, Message by Message

Below is the `messages` array of the third and last request of a coding agent's conversation on the Claude API. The request goes through `client.messages.create` in the Python SDK with model `claude-opus-5-6`, and its `tools` hold the custom tool `run_tests` and `{"type": "wait_20261101", "name": "wait"}`.

```python
messages = [
    {"role": "user", "content": "Run the tests of the api package and tell me what failed."},
    {"role": "assistant", "content": [
        {"type": "tool_use", "id": "toolu_01", "name": "run_tests", "input": {"package": "api"}}]},
    {"role": "user", "content": [
        {"type": "tool_result", "tool_use_id": "toolu_01",
         "content": "Started job 12. The tests are still running.", "status": "running"}]},
    {"role": "assistant", "content": [
        {"type": "text", "text": "The tests are running."},
        {"type": "tool_use", "id": "toolu_02", "name": "wait", "input": {}}]},
    {"role": "user", "content": [
        {"type": "tool_result", "tool_use_id": "toolu_02", "content": "A result arrived."},
        {"type": "tool_result", "tool_use_id": "toolu_01",
         "content": "227 passed, 1 failed: test_login"}]},
]
```

**Message 3** makes the call async. The `"status": "running"` field keeps `toolu_01` open for more results. Without that field, this first result would be final despite its sentence, and message 5 could not add an outcome.

**Message 4** holds the `wait` call, whose input is empty. A call to the wait tool can't itself be async, just as server tool and MCP connector calls can't. The application holds back its answer for the 4 minutes that the tests take.

**Message 5** answers `wait` and delivers the late result together. The late result has no `status`, so it ends the call.

The array contains none of the text that the API adds to running results and late results, such as the short reference that each async call receives. The application neither writes nor parses it. Only Claude uses the reference, which differs from the call's `id`. A real loop accumulates this history one request at a time.